**Why a deleted tunnel route can survive an upgrade**

A route to an upstream MCP server that an operator meant to delete may still be present after a Helm upgrade, with no error reported. On a Claude Platform MCP tunnel, a research preview feature installed through the Anthropic Helm chart, this can come from Helm's deep-merge behavior, which may leave removed entries in place. The way to avoid it is to maintain one full `values.yaml` describing the whole configuration and supply it as `-f values.yaml` on each `helm upgrade`, in place of depending on the `--reuse-values` flag.